**Q: The SDK parses tool input into typed objects, so off-screen clicks get filtered before my driver sees them, correct? If one slips through, I'll clamp it to the edge.**

Neither assumption is safe. For the beta computer toolset (`computer_toolset_20260801`), the Anthropic Python SDK checks the types in `input`, not the values. Your `BetaAbstractComputerToolset20260801` subclass should raise `ToolError` for a coordinate outside the display instead of clamping it. Do the same for a `duration`, `repeat` or `scroll_amount` that your backend should not honor.

```py
from anthropic.tools import ToolError

def left_click(self, context, input) -> None:
    if not self.backend.in_bounds(input.coordinate):  # your own check
        raise ToolError("Coordinate is outside the display.")
    self.backend.click(input.coordinate, input.text)
```

The model reads the error text and the run continues.